Ren, a sales-systems analyst, knows the rules for testing his company's tool server but wants to see what a strong question looks like before drafting his own.

The MCP Server Evaluation Guide in the mcp-builder skill of Anthropic's anthropics/skills repository offers four sample question-and-answer pairs as good questions. A multi-hop question requiring deep exploration (GitHub MCP) asks for the primary language of an archived repository and answers `Python`. A question needing context without keyword matching (Project Management MCP) answers `Product Manager`. A multi-step aggregation (Issue Tracker MCP) over critical bugs from January 2024 answers `alex_eng`. A synthesis across multiple data types (CRM MCP) about a plan upgrade in Q4 2023 answers `Healthcare`. All four rest on historical or completed data, and each has one simple, verifiable answer.